**Servers recognized for prompt-free read-only tools**

The recognized servers in Claude Desktop on 3P (20.3155.0 or later) are those whose read-only tools with no `toolPolicy` entry run unprompted in the Claude tab. They include:

* **Microsoft 365**: the local connector, and the remote connector at `microsoft365.mcp.claude.com`
* **Google**: its own servers for Gmail, Calendar, Docs, Drive, Sheets, and Slides
* **Other vendors' own servers**: Asana, Atlassian, Box, Canva, Figma, HubSpot, Intercom, Linear, monday.com, Notion, and Slack

Descript's and Granola's servers also qualify, but for only some of their read-only tools.